Mei asked the Claude API for the details of twelve lab reports by ID and got eleven back. The call succeeded and nothing in the response mentioned the twelfth, so she began searching her own code for an off-by-one bug.

The shorter result is expected behavior of the Claude API's List Files endpoint, `GET /v1/files`. When the `ids[]` query parameter is supplied to restrict results to particular files, any ID that does not resolve to a visible file is silently omitted. Deleted files fall into this group. If a teammate removed one of the reports, its ID simply produces no entry in the `data` array.

To find the missing report, Mei compares the IDs that she sent with the `id` values in `data`. Looking on a later page won't help, because a request with `ids[]` always returns a single page with `next_page` null.